The Vanta connector's listing in the Claude marketplace on claude.com carries a warning about trust: "Only use plugins from developers you trust." The listing explains that Anthropic does not control which tools developers make available. It also says that Anthropic cannot verify that those tools will work as intended or that they won't change.